**Q: We run Claude Managed Agents sessions through both the Claude API and Claude Platform on AWS. Is workspace geo handled the same on each?**

It is set differently, although the value is the same today. Workspace geo is the Claude Platform setting for where data is stored at rest and where endpoint processing, such as code execution, occurs. Claude Managed Agents respects the workspace geo configured in the Claude Console, which is set when a workspace is created and can't be changed afterward.

On Claude Platform on AWS, workspace geo is not configurable, and Managed Agents sessions there run with an effective workspace geo of `"us"`. That is also currently the only workspace geo available. Where model inference runs is a separate matter, controlled by `inference_geo` in the agent's model configuration.